**Q: I run a small bakery and I'm hopeless at writing. If I use the Instant Website plugin from WeInc with Claude, who writes the text, and how long will I be waiting?**

Claude writes it. With Instant Website by WeInc, you tell Claude what your business does, and Claude writes the site's words from what you said. Your part is the description: what the bakery sells, where it is and when it opens. As for the wait, WeInc's listing in the Claude marketplace says the site is made in about a second. That figure covers making the site. Putting it live is a separate step that happens only after you say yes.